`ANTHROPIC_API_KEY` and `ANTHROPIC_AUTH_TOKEN` are the two variables that can supply a credential to `run_morning_digest.py`, the headless merchant digest script in Anthropic's commerce-agents repository. The default client of the Messages API runtime that the script uses reads either one. Failures are reported through the script's exit status: 2 means that no credential worked, and 1 means any other failure.